A design system plugin for Claude Desktop on third-party (3P), which packages brand and style templates for Design and Slides, belongs in the same repository as the plugin marketplace that lists it, and a Git submodule doesn't count. If the marketplace is `acme/brands`, the plugin's folder goes inside `acme/brands`. Relocating the plugin there is the remedy when the design system doesn't appear and the app's `main.log`, found in its logs folder, shows the plugin's name alongside the word `external`.